"But I saved this one myself and never typed a note," says the developer of a birdsong-identification app, looking at a warning about text that failed to load. She suspects that her account lacks some permission.

The warning on the Security posture page in claude.ai is "This attestation may have a comment that couldn't be loaded." It is placed on every attestation, so seeing it says nothing about whether a given one has a comment. Her role is not the cause either: the message is independent of role, and an Owner might get it as well.

While it shows, she cannot click **Attest** in the dialog box. Her first step is to reload the page and try again. She should not clear the attestation, because clearing permanently deletes any comment and might leave the message in place.